To be safe, the author of a spreadsheet-cleaning agent on the Claude API asked for its instructions to stay stored for a full hour. The agent works through rows without stopping, and each turn generates in about 30 seconds. Costs went up and nothing else improved.

Claude prompt caching charges 1.25× base input price to write an entry with the 5-minute lifetime (TTL) and 2× with the 1-hour TTL. For continuous traffic, or an agent loop whose turns generate in well under 5 minutes, every request already refreshes the entry when it reads it. The 5-minute TTL is strictly cheaper there, because the 1-hour TTL adds only the doubled write price.

The fix is to drop `"ttl": "1h"` and use the default:

```json
"cache_control": {"type": "ephemeral"}
```

A generation that runs past 5 minutes between reads is a different case, since the timer runs from each request's start.